**When a served relaunch value under `bootstrap` is no longer read**

A served Claude Desktop configuration that kept its relaunch enforcement value in the `bootstrap` object stopped having that value read in v1.46388.1 (2026-09-04), a change marked as breaking. The fix is to move it from `bootstrap.relaunchEnforcementHours` to `lifecycle.relaunchEnforcementHours`. Be aware that releases older than v1.46388.1 do not read the `lifecycle` path. Only the nested served format was affected: in MDM and in flat form, the key is still called `relaunchEnforcementHours`.